**Q: When Claude executes code on Claude Platform on AWS, does it run on compute I have to provision in my account? And do tools and thinking behave like the regular API?**

The code execution tool runs code in Anthropic's managed sandbox. Anthropic operates Claude Platform on AWS, while AWS supplies authentication, IAM-based access control and billing.

All tool use capabilities are available on the platform. For thinking, adaptive thinking and the effort parameter take the same parameters as on the Claude API. Extended thinking does as well, with one condition: it works only on the models that support it, so confirm support for the model version you're calling. Thinking settings written for the first-party Claude API therefore carry over without renaming.